**Building the tools array from plugins: rules for a Claude API application**

Some applications assemble their Claude API `tools` array at run time from whichever plugins are active. Four rules keep such a registry from causing tool use failures.

**Reject duplicate names at registration.** Two plugins can each export a tool called `create_event`. A name collision is a likely cause when Claude never calls a tool, so scan the merged list for repeats.

**Require a "use when" sentence.** Plugins written separately tend to describe similar tools in similar words, and ambiguous descriptions are the likely reason Claude calls one tool in place of the intended one. Each description should state the situation that calls for the tool in addition to what it does.

**Freeze the list while a server tool is pending.** A `server_tool_use` or `mcp_tool_use` block without a result block marks a server tool that is still waiting to run. A follow-up request that prevents it from running fails with `was found without a corresponding ... block`. The error text and the previous `stop_reason` identify the cause, the first matching case applies, and the first case to check is a tool that has dropped out of the request. If a plugin supplying `web_search` is unloaded at that moment, the message ends with ``but no `<name>` tool was provided`` (with `web_search` as the name) or `is not available after the last message`. Resend the earlier `tools` array, along with the same `mcp_servers` when the tool is an MCP tool.

**Apply call options up front.** A plugin that needs `disable_parallel_tool_use` must get it onto the request that returns `tool_use`. Adding it to a subsequent request does nothing to calls already made, which makes the option appear ignored.